Going back to an earlier state of a Claude 3D Builds design takes three steps: click the version number shown at the top, for example v3, pick the version wanted, and confirm with "Restore this version." Seeing inside the design is done with either "Section" or "Explode," and checking a distance is the job of "Measure." 3D Builds is in beta on the Pro, Max, and Ultra plans.